**Authentication for Delete Service Account Workspace Member**

Delete Service Account Workspace Member, the Claude API endpoint that removes a service account from a workspace, accepts an OAuth access token that carries the `org:admin` scope. The token is sent as the bearer value in the `Authorization` header. Admin API keys are not accepted by this endpoint, so a script that holds only an Admin API key cannot use it to remove a service account's workspace membership.